To show where a stock's current price and target price fall against several valuation ranges, Anthropic's initiating-coverage skill (equity-research plugin, anthropics/financial-services) overlays two vertical lines on a set of horizontal range bars. The current price is drawn in red with dashes, and the target price is drawn in solid black. Every bar stands for one method, such as DCF analysis, trading comps or precedent transactions in the sample data, and spans low to high price per share with both ends labeled in dollars. Task 4 calls this the valuation football field.